**Keeping AI impact assessments separated by matter**

Reading another matter's files is forbidden to Claude unless `Cross-matter context` is `on`. Work for the active matter draws on its `matter.md`, and results land in `~/.claude/plugins/config/claude-for-legal/ai-governance-legal/matters/<matter-slug>/`. All of this applies only when `## Matter workspaces` in the practice-level CLAUDE.md is enabled, which is not the default for in-house users. With workspaces on and nothing active, the user is prompted to run `/ai-governance-legal:matter-workspace switch <slug>` or answer `practice-level`. These rules are set by the `aia-generation` skill in the ai-governance-legal plugin of anthropics/claude-for-legal.